**Q: I run Code sessions in bypass permissions mode. I assume that skips every prompt for Microsoft 365 write tools, sending email included?**

Not every prompt. With Claude Desktop 20.12914.0 or later, a Code session in bypass permissions mode calls the local Microsoft 365 connector's write tools without asking, with eleven exceptions: `outlook_delete_event`, `outlook_respond_to_event`, `outlook_set_vacation`, and the eight send tools. Those aren't covered by the bypass. The remaining write tools do run with no prompt in that mode, including ones such as `outlook_batch_delete_messages` and `sharepoint_delete_item`. An administrator who wants a prompt for one of those can set it to `"ask"` in the connector entry's `toolPolicy`.